The `?` key in Claude Code shows the keyboard shortcuts for your current terminal or IDE. Press it inside a session, which is one run of `claude` in a directory from launch to exit. It matters because shortcuts vary slightly between environments, so a general list of keys like Shift + Tab, Esc, or Ctrl + R may not match your setup exactly. What `?` displays is the exact list for the environment you are in.